**Approval callbacks and URL policies for a browsing agent**

Developers who let Claude operate a browser may want their own approval callback in the loop, plus policies on URLs and files. The SDK can run both, together with the tool loop itself, while the actual browser or desktop automation remains the developer's code, written as one method per tool in a subclass. This arrangement comes from the classes for the browser use tool and the computer use tool. They were added in beta on October 7, 2026, for TypeScript in SDK 0.132.0 and for Python in SDK 1.12.0.